The Agent Battle `mining` skill, part of Anthropic's Claude Managed Agents workshop demo set in Minecraft, says what to do once a diamond vein is exhausted: relocate. It has the agent call `go_near` with a position 30 or more blocks away horizontally, keeping the same y, before it searches again. The skill's reasoning is that diamond veins do not cluster, so tunneling the same corridor repeatedly wastes turns.